Reviewing a draft memo, a compliance lead called Ingrid stops at a table of fund categories that her colleague pulled up in Claude. Before she signs off, she wants to know where those categories came from and how firmly the memo can state them.

The table came from the Clarity AI plugin for Claude, which returns simulated Article classifications under SFDR 2.0, a framework proposed by the European Commission. According to Clarity AI's marketplace listing, the classifications rest on two things. One is Clarity AI's regulatory disclosure data. The other is Clarity AI's proprietary modelling of the November 2025 proposal.

Because the modelling is of a proposal, the results simulate a proposed framework rather than final rules. Ingrid edits the memo to say so, labelling each entry as a Clarity AI simulation based on the November 2025 SFDR 2.0 proposal.